**Anthropic Privacy Center: dictation coverage by product type**

The Anthropic Privacy Center explains what personal data is collected by dictation, the feature for speaking a prompt on the Claude mobile apps. It treats two product groups separately. One description covers commercial products, for example Claude for Work and the Anthropic API. The other covers consumer products, such as Claude Free, Pro and Max, along with Claude Code when it is used with those accounts.